A freelance designer is sketching a trip-planning app for a client and knows it will need outside services to supply data. She has no idea which ones exist, and she would rather ask Claude than open twenty browser tabs of documentation.

The Claude marketplace lists a plugin for this kind of search, called Orbit by Postman API and MCP Server. It lets users discover APIs, the interfaces through which one program calls another, using Postman Orbit. The listing describes Postman Orbit as "an agent-friendly search API designed for AI-powered app design," which matches her stage of work: deciding what an app should be built on.

To get it, she opens the plugin's page at claude.com/marketplace/plugins/orbit-by-postman-api-and-mcp-server and selects Add to Claude, which opens in a new tab.